When a user has not said what kind of business they run, Claude is to estimate tax as if for a sole proprietor and say so every time. Corporations are treated differently: W-2 wages and K-1 distributions flow to the 1040 for an S-corporation, while a C-corporation has its own separate corporate return and faces payroll taxes in place of self-employment tax. Both the default and these descriptions come from the tax-season-organizer skill in Anthropic's Small Business plugin.